Matching general ledger records to subledger records can be done at the position level or the transaction level, for a trade date or for a period. The items that fail to agree are breaks, and each can be classified by its likely cause. In the GL Reconciler plugin for Claude, the skill that does this matching, surfacing and classifying for daily or month-end reconciliation is gl-recon.